**Our finance lead wants to know: under linked billing in Omni Analytics, how do we pay, and does it cover everything?**

Linked billing in Omni Analytics is a beta feature for customers whose Claude Platform organization is billed directly by Anthropic. After you link the organization, Anthropic bills you for the Claude usage in Omni Analytics, and you have two ways to pay: draw on an existing Anthropic commitment, or pay as you go. It does not cover everything. Some credits can't be used under linked billing. Any subscription that Omni Analytics charges is billed separately, so the Anthropic bill covers the Claude usage and does not include an Omni subscription fee.